Anthropic-managed storage is where Sealed Safety Data might go for a while after you turn on Enterprise Frontier Safeguards (EFS, in beta) for a workspace on Claude Models on Google Cloud (Anthropic managed). Sealed Safety Data is the data that EFS directs to the bucket selected under **Sealed Safety Data storage**, but only once that selection takes effect. A Legacy Zero Data Retention (ZDR) arrangement doesn't exempt your organization from this gap. While the selection is pending, limit the workspace to test requests and keep sensitive data out of them.